A finance director at a mid-sized retailer wants only her revenue team to try asking Claude about billing at first. The admin's plan is to save the Stripe key now and sort out which channels get it tomorrow.

That order would open it to everyone overnight. In Claude Tag, the first credential added for a service such as Stripe from the **Claude's connectors** tab is on in every workspace and channel as soon as it is saved. Claude can answer billing and subscription questions in any channel where the Stripe connector is on.

The admin should reverse the steps. To give the connector narrower reach, he checks where a new connector applies before he saves it. Clicking **Connect** in the form under **Organization settings > Claude Tag > Claude's connectors** is what saves the connector, so the decision about reach comes before that click.